`allow_auto_merge: true` lets Claude's PR Steward start by itself on a listed bot's pull requests that have GitHub's auto-merge on. Add it under `steward:` in `.claude/skills/steward/SKILL.md` on the default branch:

```yaml
steward:
  bot_authors: ["bot:renovate"]
  allow_auto_merge: true
```

With the key set, a fix can merge before any person reads it, unless branch rules require a review. If PR Steward skipped a pull request before you added the key, have the bot push to it again.